**Am I right that the admin read scope for Zoom Clips adds just one API over the regular read scope?**

You are. Among Zoom's classic OAuth scopes, `clips:read:admin` lists everything that `clips:read` lists, plus Transfer task status check.

According to the Zoom plugin's `classic-scopes.md` reference, `clips:read` has five associated APIs: List all clips, Get a clip, Download a clip, List clip comments, and Get collaborators of a clip. With the transfer task status check, `clips:read:admin` comes to six. The two scopes carry an identical description, "View your clips information", so the difference shows only in their API lists.